A backend developer at a logistics startup wants her new teammate to join the company's Claude Console organization before their first sprint together. She has her own login and assumes she can send the invitation herself, but she is not an Admin.

She needs an Admin to do it. In a Claude Console organization, only organization Admins can manage members and invitations. That covers sending new invitations and revoking pending ones. The practical move is to send the teammate's email address to someone who holds the Admin role. That Admin logs in, opens the Members page at platform.claude.com/settings/members, clicks "+ Invite," enters the address, picks a role from the drop-down, and clicks "Send Invites." The Claude Help Center article "Claude Console roles and permissions" is the place to read more about the roles.